**Q: I've run plenty of CI fleets, and now I'm taking a Claude Code self-hosted environment to production. I figured that once the Agent Proxy is production-ready, the runners are covered too. Am I missing something?**

Yes, the runners have their own production work. Deploying Claude Code self-hosted environments to production involves three things for the runner fleet: hardening, egress (the outbound traffic a runner is allowed), and git.

The self-hosted Agent Proxy, currently in public beta, has a different production list: runner registration, paths around the proxy, git and GitHub limits, and Kubernetes. Git shows up on both lists, and with a proxy in place, runners should run as a non-root user and reach only what the runner egress rule allows. Work through the fleet's hardening, egress, and git setup in addition to the proxy's items.